Priya's company reaches Claude through Amazon Bedrock, and she works in Claude Code from a terminal. A colleague keeps mentioning a Claude Code feature called Code Mode, and she wants to know whether her cloud setup can use it or whether she needs a different way to connect.

It depends on her version. Claude Code 2.1.331, released on November 23, 2026, added Code Mode support in terminal sessions on four platforms:

- Amazon Bedrock
- Google Cloud's Agent Platform
- Microsoft Foundry
- Claude Platform on AWS

Bedrock is on that list, so Priya only has to check which version she has installed:

```bash
claude --version
```

The support arrived in 2.1.331, so an older installation needs upgrading. The release described it for terminal sessions specifically, which is how Priya works.